**Q: Users say "I'm done" in a dozen ways. I assume one scenario that mentions the variety is better than a bullet per phrase in my Claude Code agent file?**

You assume correctly. The triggering guide in the agent-development skill of Anthropic's plugin-dev plugin says that when one intent is commonly phrased several ways, the author should collapse it into a single prose scenario that names the variation. It warns against writing three near-duplicate scenarios that differ only in the literal phrase. Its example is:

> **Pre-PR sanity check.** The user signals (in any phrasing — "ready to open a PR", "I think we're done here", "let's ship this") that they're about to open a pull request.